**Limiting an agent to the MCP servers defined in code**

Sometimes a Python agent should run with exactly the MCP (Model Context Protocol) servers written in its script, with nothing brought in from user settings or project settings. An agent meant to explore a repository through the Git server alone is one such case. The Claude Agent SDK provides this through an option on `ClaudeAgentOptions`: passing an empty list to `setting_sources`.

```python
setting_sources=[],  # only the MCP servers configured here; no user/project settings
```